The Code Modernization plugin's live progress pane, in early access, does not call a model. It reads the brief's phases and approval by pattern from the file, and it takes the verdicts from `VERIFICATION.json` as that file's script wrote them. Anything that cannot be read in these ways is shown as unknown and is not guessed.